# Troubleshooting: Claude Code can't clone a private plugin marketplace

**Symptom:** `/plugin marketplace add` or `claude plugin marketplace add` fails for a marketplace (a plugin catalog) in a repository that needs credentials, and no password prompt appears.

**Background:** A private marketplace, on GitHub or any other git host, uses the same add commands as a public one. Claude Code clones it with the git credentials already on your machine and never prompts. The same credentials apply to `/plugin install`, `/plugin marketplace update` and `claude plugin update`.

**First, check whether you need to add it.** If your organization registers the marketplace for you through managed settings, you don't add it yourself.

**For an HTTPS URL:** confirm that a git credential helper holds your access. Access from `gh auth login`, the macOS Keychain or `git-credential-store` works. Git's prompts and askpass programs are switched off, even one set in `GIT_ASKPASS`, so a missing credential ends in a failed clone.

**For an SSH address:** the host must already be listed in your `known_hosts` file, and the key must work without a passphrase prompt. Also look at `GIT_SSH_COMMAND`, `GIT_SSH` and your git config's `core.sshCommand`, because Claude Code runs any SSH program named there.

**For GitHub `owner/repo` shorthand:** work out which protocol was used. Claude Code tests whether your SSH key authenticates to `github.com`, clones over SSH if it does, and uses HTTPS if it doesn't. To skip that test and always clone over HTTPS, set this variable:

```bash
export CLAUDE_CODE_PLUGIN_PREFER_HTTPS=1
claude plugin marketplace add your-org/plugins
```

The HTTPS requirements above then apply.